Publishing moves a Sign in with Claude (beta) OAuth app toward a wider audience. A newly registered app starts in testing, and during testing only its test users can sign in. To let other people in and open the app to any Claude user, the developer publishes it, and Anthropic reviews it.